Self-hosted runners for Claude Code can end up cloning over https if users' CLIs get updated first and the runner's `--git-ssh-rewrite` names only `ssh.bitbucket.org` or `altssh.bitbucket.org`, so those runners should be updated ahead of the CLIs. The runner's key also needs access to bitbucket.org repositories, because `--git-ssh-rewrite ssh.bitbucket.org` was widened to include them. These changes came on December 3, 2026 in version 2.1.335, which reported bitbucket.org as the session source and in OpenTelemetry repository attributes, and let `--teleport` match those sessions, by treating ssh.bitbucket.org as Bitbucket Cloud.